`cache_control={"type": "ephemeral"}`, passed directly to `client.messages.create` in the Anthropic Python SDK, switches on automatic prompt caching. It sits beside `model` and `max_tokens`, not inside a message, and the API caches up to the last cacheable block.

```python
import anthropic

client = anthropic.Anthropic()

response = client.messages.create(
    model="claude-opus-5-6",
    max_tokens=1024,
    cache_control={"type": "ephemeral"},
    system="You are a cooking assistant.",
    messages=[{"role": "user", "content": "How long should bread dough rise?"}],
)
print(response.usage.model_dump_json())
```

The last line prints the response's usage as JSON. Amazon Bedrock (`bedrock-runtime`) does not accept this top-level argument and returns a 400 error.